**What `tool_schema_changed` leaves unsaid**

As a diagnostic, `tool_schema_changed` establishes one thing: an existing tool's definition differs from the one in place when a `thinking` block was minted. It accompanies `prefix_binding_mismatch`, the Claude API's preserved-thinking finding for a conversation that changed ahead of a replayed block, on models such as Claude Fable 5.1. The pattern cannot narrow the edit down to a field, since the API uses this same word for a description edit and for an `input_schema` edit. A developer has to compare both parts of the tool.